**Why does my Claude API agent get slow and expensive when it calls ten tools in a row?**

*Each tool runs fast on its own, but the whole chain drags and my token count balloons.*

That pattern comes from how standard tool use works in the Claude API. Every tool call is its own round trip. Claude requests the tool, the result is placed in Claude's context, Claude reasons over it, and only then does it request the next tool. A chain of ten calls goes through that cycle ten times, so latency and tokens add up at each step. Most of the intermediate data is never needed again, yet it still passed through the context. Programmatic tool calling, where Claude composes the calls into a script, targets this cost.